Sending a DMCA takedown against a use that fair use protects is precisely the exposure that §512(f) creates, so two of three possible fair-use ratings halt the drafting. If the user concludes that fair use is "debatable" or "likely," Claude stops and sends the matter to attorney review before any notice goes out. The third rating is "unlikely," and whichever one the user picks gets written into the notice file. This stop rule belongs to the fair-use gate in `/ip-legal:takedown`, part of the ip-legal plugin in Anthropic's claude-for-legal repository.